**We take our whole worker fleet offline for maintenance. What becomes of sessions created during that window?**

They wait. In a Claude Managed Agents (beta) self-hosted environment, a session whose work no worker claims stays queued and does not fail.

Since no failure will flag the situation, look at the environment's work queue stats. `depth` is the number of items waiting to be claimed, and `workers_polling` is the number of workers that polled in the last 30 seconds. Both come from `GET /v1/environments/{environment_id}/work/stats`, or from `ant beta:environments:work stats` on the CLI. Check the same two fields whenever a session remains queued after the fleet returns.